**Four controls, one Claude Console page**

Changing web search for an organization, changing web fetch, changing the MCP connector and blocking linked images or PDFs are four distinct adjustments on Claude Platform. Someone who wants to alter web fetch gains nothing by toggling **Allow images and PDFs by URL**, since that switch concerns `url` sources for images and PDFs. Web fetch has its own setting, as do web search and the MCP connector. The place to find all of them is the **Capabilities** page in the Claude Console.